**The 5-minute limit on redeeming a refusal's token**

Five minutes is the window for redeeming the token that a refused Claude request returns under fallback credit (beta `fallback-credit-2026-07-01`). A retry that carries the token after that window is rejected, and the way forward is to send the request with no token attached. The rejection is a 400 response of type `invalid_request_error`, and its message reads:

```text
fallback_credit_token: has expired; retry without it
```